**Q: The Claude API has so many ways to cut latency. Do I have to benchmark every combination to find the best setup?**

No, and the Claude Cookbook's latency optimization guide (November 2, 2026) avoided that because testing every combination would exceed a reasonable budget. It sorted the latency levers into three groups first. Clear wins help latency and cost with no tradeoff. Ruled-out levers don't fit the product's shape, degrade latency, or push accuracy below the quality bar. The third group sped things up alone, but their interactions were unclear. The guide turned the clear wins on as the new baseline, dropped the ruled-out group, and ran a multivariate test on the third group only. Each product then picked the fastest setting that cleared its quality bar.